**Since we host Claude Managed Agents ourselves, risk detection analyzes everything locally and costs nothing extra, right?**

No on both counts. You turn risk detection on in the console on your own server, but a check sends the content of recent sessions to your inference provider, and the calls are billed to you. That is also why the server's inference credential has to be able to call Claude Haiku 5.5 (`claude-haiku-5-5`). Timing matters as well: the first check starts immediately once you click **Turn on for all agents**, the last setup step. Uncheck any agents that you want excluded before that click, and read the risk detection pricing page for what checks cost.